**We run our Claude Enterprise MCP tunnel on a single box with Docker Compose. I assumed zero-downtime edits need Kubernetes or a second server. True?**

No, one host can do it. Start a second Compose project from the same deployment directory, confirm it works, and only then stop the first project. The host keeps serving throughout.

The standard Compose deploy behaves differently. It recreates the `mcp-proxy` and `tunnel-client` containers together, and the host takes no new requests until the open calls end and the new tunnel client connects.

The overlap method has four conditions: the tunnel is below its tunnel client limit; `docker-compose.yaml` defines only `setup`, `mcp-proxy` and `tunnel-client`; the file has no `name`, `networks`, `ports`, `container_name` or named volume; and your MCP servers don't use the first project's Docker network.